**I assumed that reading Anthropic's compliance Activity Feed by time range gives different records than reading it with a cursor. Is that right?**

No, the records are the same. The Compliance API Activity Feed can be consumed in two ways, and both return identical `Activity` objects. In window polling, you periodically request a time range bounded by `created_at.gte` and `created_at.lt`. In cursor-driven incremental reads, you save a cursor from one response and send it with the next request. What separates the patterns is the state that your client keeps between calls, so choose on operational grounds and not on the data that comes back.